`MNS150MI_GetUserData_CurrentUser` is the call that the Claude for Manufacturing plugin uses as its connection test for the Infor M3 ERP system. It returns four values for the signed-in user: `Company`, `Division`, `Facility` and `Warehouse`. The call pulls no business data. In a session it appears as the tool `M3_MNS150MI_GetUserData_CurrentUser`, following the `M3_<program>_<transaction>` naming pattern of M3 tools.